From 2,500 developers already onboarded to 3,500 expected within the coming months: that was the scale of one cybersecurity company's rollout of Claude on Google Cloud at the time Anthropic's customer case study described it. The rollout belonged to Palo Alto Networks, which was deploying Claude across its global engineering organization to improve developer productivity.